**The CA check after setup with a new token**

The CA check reviews the certificate authorities (CAs) of a Claude Enterprise MCP tunnel after setup passes with a new token. Any install or procedure that setup interrupted is finished first. The check then happens immediately, with one exception: if setup added a CA, or the procedure goes on to serve a new certificate, it waits until that certificate is served. Also decide whether to switch to a CA that setup added, unless setup interrupted a CA replacement. Research preview tunnels need release 3.0.0 or later.